**Q: Does it matter whether our teams get Claude through a cloud provider? I'd rather pick tools first and sort out the infrastructure questions later.**

It matters, and Anthropic's "The path to an AI-native SDLC" (December 17, 2026) advises the opposite order. The authors tell organizations to find out whether their teams use Claude directly or through a cloud provider, and to identify what must stay in their network. Their reason is that some features depend on the provider, so these questions should be decided before you choose tools. The advice belongs to the article's prerequisites, where it recommends reviewing how different features work with your stack.